A platform engineer runs an MCP server behind a load balancer that picks a backend by reading a request header. She wonders what happens when the header names one tool and the JSON body names another: the balancer would route on the first while the server runs the second.

The Model Context Protocol (MCP) Streamable HTTP transport, revision 2026-07-28, addresses this with server validation. Any server that processes the request body MUST reject a request whose header values disagree with the corresponding body values. The rule prevents security vulnerabilities that can appear when components on the network trust different sources of truth. In her server, she compares each mirrored header, such as `Mcp-Name`, with its counterpart in the body before executing anything, and she refuses the request when the two differ.